Claude Security is a capability built into Claude that watches codebases continuously for security vulnerabilities. It tracks each finding until that finding is fixed, and it suggests targeted patches that a human then reviews. The capability helps teams find and fix issues that traditional methods often miss. Claude Security is in beta and is available to users on Enterprise plans.